# Code review: an "add it and try again" fallback in Python

This function chooses a recovery step when the Claude Admin API rejects a project tag (beta, header `ce-project-tags-2026-10-09`). It receives the status and the parsed error body.

```python
def next_step(status, body):
    if status == 400:
        return "add the value to the list, then resend"
    return "escalate"
```

**Comment 1.** Adding helps only when a list-only tag key returns `tag_value_not_on_list`, meaning that the value isn't active on the list. Even then, an archived value has to be restored by an owner.

**Comment 2.** For a key that takes any value, listing or adding values fails with `tag_key_not_list`. Such values go directly onto the project.

**Comment 3.** Two archive cases are ignored. `tag_key_archived` means that the key itself is archived. `tag_value_archived` means that an any-value key has this value archived on the list that it keeps, which calls for a different value.

**Comment 4.** The function assumes that it knows which value failed, but these errors don't name the tag. Callers must send tags one at a time to find it, and since every accepted request takes effect, a partial set of tags can remain on the project.

Suggested revision:

```python
STEPS = {
    "tag_value_not_on_list": "add the value; if archived, ask an owner to restore it",
    "tag_key_not_list": "set the value on the project without adding it",
    "tag_value_archived": "use another value",
    "tag_key_archived": "stop: the tag key is archived",
}

def next_step(body):
    code = body["error"].get("details", {}).get("error_code")
    return STEPS.get(code, "escalate")
```